**Q: Am I right that the assistant-ui quickstart for Claude Managed Agents has no database at all?**

You are. The app in Anthropic's claude-quickstarts repository has no database anywhere, because Managed Agents sessions already serve as one. Two assistant-ui runtimes connect the UI to that session data. `useExternalStoreRuntime` takes the folded message array, meaning the messages that the app's reducer builds from a session's event log. `useRemoteThreadListRuntime` takes the session list and uses it as the sidebar. So the thread's contents come from session events, and the list of conversations comes from the list of sessions.